**Q: We have hardly any documentation on the accused device, but plenty on a similar model. I figured `/claim-chart` would fill the holes from the similar product. Won't it?**

A: That's what the skill forbids. The `/claim-chart` skill in Anthropic's litigation-legal plugin has a rule called "No silent supplement," which reads: "Thin documentation means `needs-evidence`, not extrapolation from similar products." Where the material on the accused device doesn't show whether a claim element is present, Claude is told to mark that element `needs-evidence`, the label for "can't tell from available material." In patent mode, the needs-evidence list is the skill's priority output, and open questions name what would confirm the mapping, such as a teardown, source code, a deposition or an expert.